Handling large outputs is a requirement on the grader, the scoring function, in an eval for a Claude API application. The grader has to cope with the longest output that a model might produce, without truncating it, timing out or crashing. If the grader does crash, the result is recorded as `status: error`. It is not counted as a failure of the model under test.